**At month end I need to know which regular supplier bills haven't shown up in wflow.com. I assumed the Wflow plugin's missing-recurring-invoices skill checks invoices we send out. Have I got that backwards?**

You have it backwards: `missing-recurring-invoices` looks at received invoices, which is what you need. This skill in the Wflow plugin for Claude is meant for accountants. It finds regular received invoices, such as rent, energy, licences and services, that are missing in wflow.com for a month.

It then prepares an Excel basis for accruals, with details that include the amount, cost centre, contract and activity. Outgoing invoices belong to a different skill in the same plugin, `issued-invoices-import`, which imports them from another system. The Wflow plugin requires the wflow MCP server.